The BoldTrail plugin for Claude is intended for real estate agents, team leads and brokers who use BoldTrail. A BoldTrail account is required, and the user signs in with that account. Once signed in, the user can work their BoldTrail database through Claude in plain language, including looking up contacts and adding notes to them.